Sending one message to Claude Sonnet 5 in Amazon Bedrock from Python takes three steps: create a client for an AWS Region, call `client.messages.create` with the model ID, `max_tokens` and the messages, then loop over `message.content` and print the blocks whose type is `"text"`. For the bedrock-mantle endpoint, the class to import from Anthropic's Python SDK is `AnthropicBedrockMantle`.

```python
from anthropic import AnthropicBedrockMantle

client = AnthropicBedrockMantle(aws_region="us-east-1")
message = client.messages.create(
    model="anthropic.claude-sonnet-5",
    max_tokens=1024,
    messages=[{"role": "user", "content": "Hello, Claude"}],
)
for block in message.content:
    if block.type == "text":
        print(block.text)
```